**Seeing Safety Cases without seeing message text**

*If I let someone view Safety Cases on Claude Platform on AWS, I assume they can read the flagged prompts too? And is responding to a case just leaving a comment?*

Neither assumption holds. The Safety Cases API is for reviewing messages flagged by automated safety monitoring, and it separates these rights. Reading the prompts and responses of flagged messages is authorized by a single IAM action, `RevealAccountComplianceReviewItem` (`GET /v1/compliance/review/items/{id}`). Granting `RevealAccountComplianceReviewCases` or `RevealAccountComplianceReviewNotices` does not authorize access to that content.

Responding does more than add a comment, because it closes the Safety Case. The action is `RespondToAccountComplianceReviewCase` (`POST /v1/compliance/review/cases/{id}/respond`). Both names take the `aws-external-anthropic:` prefix in a policy.